**Sign-in to the Claude Office add-in fails with AADSTS50011 on our own Entra app. What's wrong?**

`AADSTS50011` is a redirect URI mismatch. When you register your own Entra (Azure AD) app for the add-in, as the claude-for-msft-365-install plugin describes, it needs two redirect URIs. The error means one of them is missing or was added under the wrong platform:

```
brk-multihub://pivot.claude.ai
https://pivot.claude.ai/msal-redirect.html
```

Open the app's *Authentication* page and confirm that both sit under the Single-page application (SPA) platform, not Web and not Mobile/desktop. The first URI serves the nested app authentication (NAA) broker used by desktop Office and Outlook web. The second is the fallback for Excel, Word and PowerPoint on Office for the web.